**`BetaBase64PDFBlockParam` is missing in `anthropic` Python 1.x. Do I have to restructure my document blocks?**

No restructuring is needed. The 1.x release of the `anthropic` Python SDK removed the name `anthropic.types.beta.BetaBase64PDFBlockParam`, and its replacement, `anthropic.types.beta.BetaRequestDocumentBlockParam`, is an identical type. The upgrade is a pure rename:

```python
# 0.x
from anthropic.types.beta import BetaBase64PDFBlockParam

# 1.x
from anthropic.types.beta import BetaRequestDocumentBlockParam
```

Change the import first, then replace every other reference to the old name across your code. Since the types match, the blocks you build keep their existing shape. Running `pyright` or `mypy` with 1.x installed is a good way to cross-check for references you missed.